**Claude summarized a docs page for me in Claude Code but skipped a whole table. Why, and can I see what it actually read?**

For most pages, Claude doesn't get the full text from Claude Code's WebFetch tool. It asks a question about the page, and a separate model call reads the page and sends back an answer. Whatever Claude didn't ask about can therefore be absent from its reply to you, and that may be what happened to your table.

To inspect the exchange, press `Ctrl+O` in the terminal. You'll see the question Claude put to the page and the answer that came back, which shows whether the table was ever covered.